**Do I need a paid subscription to use Optilogic with Claude? How does sign-in work?**

A paid subscription is not required, but an Optilogic account is. The Claude Marketplace listing for Optilogic, a supply chain design and decision intelligence platform, says that either a free or a paid Optilogic account meets the requirement. During setup, the user is redirected to Optilogic to sign in and authorize access, so that step takes place with Optilogic. On data handling, the listing makes this statement: "Your data and models stay secure and isolated in your own account."